**Please tell me we can keep our old tunnel. Its banner reads "This is a beta tunnel", and a Tunnels API key for our Claude Enterprise org may have been copied.**

Unfortunately not. When a Tunnels API key could be exposed, a research preview MCP tunnel with that banner follows the beta tunnel steps, and these archive it permanently:

1. An Owner revokes each active key on the **Tunnels** page with **Manage keys** under **Tunnels API**.
2. An Owner removes each custom connector that points at the tunnel domain, in **Organization settings > Connectors**.
3. The Owner archives the tunnel.
4. Contact your Anthropic account team.

Your other tunnels' Beta tokens also count as exposed, so an Owner rotates them, which disconnects their clients. Afterward, check each tunnel.